`skill_id` identifies which Agent Skill an entry in `container.skills` refers to on the Claude Messages API, and its format depends on the Skill's source. Anthropic's pre-built Skills go by short names: `pptx`, `xlsx`, `docx`, and `pdf`. A custom Skill, meaning one that a developer uploaded, has a generated ID shaped like `skill_01AbCdEfGhIjKlMnOpQrStUv`. Agent Skills of both kinds are folders of instructions, scripts, and resources that extend Claude.